A Claude structured outputs request can stay within the explicit cap on strict tools (those with `strict: true`) and still be too complex. Nested objects, union types, optional parameters, and the number of tools combine, and the compiled form can grow out of proportion to the schemas as written. Since complexity lengthens compilation, the Claude API protects itself from excessive times through additional internal limits on compiled schema size.